**`us-east5`, `us-central1` and HSM for Claude CMEK**

`us-east5` and `us-central1` are the Google Cloud KMS locations that give the lowest latency for a key used with Claude's customer-managed encryption keys (CMEK). They are not mandatory, as any Cloud KMS location works. For the protection level, Anthropic strongly recommends HSM. A software-protected key remains possible: in the gcloud CLI, leave this flag out of `gcloud kms keys create`:

```bash
--protection-level=hsm
```